The correct reasoning chain for account A-2201 in the account-intelligence breakout of Anthropic's Agent SDK workshop has five steps:

1. Look at the interaction history.
2. Find the note about the executive sponsor's departure.
3. Cross-reference the churn-signals playbook.
4. Weigh the leading indicator, the departure, against the lagging one, usage.
5. Recommend a specific recovery play.

Following it turns an account that looks healthy into one rated at risk.